A technical manager gets a question from a client: which parts of your software would stop being secure if a quantum computer arrived? She doesn't know, and she also wants to learn which parts of the code a check might miss. The pqc-scan component of the Qrp plugin, listed in the Claude marketplace, addresses both. Its listing says it will "Inventory the cryptography in a codebase that a quantum computer would break, and report what the scan could not read." The first half gives her the list; the second tells her where that list has gaps. The listing says to use pqc-scan when asked about post-quantum readiness, cryptographic inventory or a CBOM, the inventory document in which Qrp records coverage and limits. Her client's question is one about post-quantum readiness. She adds Qrp from claude.com/marketplace/plugins/qrp with "Add to Claude".